Sessions in Claude Managed Agents have a lifecycle of their own. A session moves between statuses through status transitions, and two of the conditions with defined semantics are idle and terminated. The session lifecycle also includes rules for resuming. A session is one of the four core pieces of Claude Managed Agents, alongside agents, environments and vaults, and its lifecycle is distinct from the create, update, list-versions and archive operations of an agent.